**Glossary: terms for building message thread requests on the Claude API**

**Message thread.** A beta feature of the Messages API that keeps a conversation on the server for a short time, so that later turns upload only their new messages.

**Create request.** The first request of a thread. It carries the full conversation and `"thread": {"type": "create"}`.

**Continue request.** A later request. It carries the new messages and names the previous response in `previous_message_id`.

**Create-only field.** A field that may appear on the create request and nowhere else. There are two, `system` and `tools`, and any `cache_control` breakpoints on them travel with them. The thread keeps their values. A continue request that contains either key gets a 400 error, and setting the value to `null` does not avoid it.

**Fixed field.** A field that goes on every request of the thread with the value it had on the create request. The fixed fields are `model`, `tool_choice`, `thinking`, `mcp_servers` (apart from each server's authorization token), `context_management`, `output_config`, the `skills` in `container`, the top-level `cache_control`, and the set of betas in the `anthropic-beta` header.

**Free field.** A field whose value can differ from one turn to the next. `max_tokens`, `stop_sequences`, `stream`, `metadata` and `service_tier` are free, and so is any other field that Anthropic's message threads documentation does not name.

**`thread_fingerprint_mismatch`.** The code on the 400 error that the API returns when a fixed field differs from the create request. The error message names the fields that differ.

**Thread helper.** An SDK object, created in Python with `client.beta.messages.thread(...)`, that builds each request. It applies the group rules for you: continue requests go out without `system` and `tools`, and the fixed fields are repeated on every turn.